An oversized photo sent through the Claude API usually still gets processed, only at a smaller size and with its proportions intact. Its token cost therefore cannot climb past a fixed ceiling. The shrinking happens when the longest side is too long or when the image would need too many visual tokens, the 28×28-pixel patches Claude works with. The API makes an exception for computer use and browser use toolsets, refusing oversized screenshots and zoom images returned to them. Together, the long-edge limit and the visual-token limit define a model's maximum native image resolution.